`content_scan.reason`, a plugins field in the Anthropic TypeScript SDK, became an enum in version 1.21.0 (2026-12-14). Its values moved from kebab-case, with hyphens, to snake_case, with underscores: `credential-exposure` became `credential_exposure`. Code that compares against the old strings stops matching, and no error is raised.

```ts
content_scan.reason === "credential_exposure"; // value since 1.21.0
```